**Connectors and the GitHub integration under the HIPAA configuration**

Connectors, including Google Drive, Gmail, Google Calendar and custom connectors, link Claude to other tools, as does the built-in GitHub integration. In a Claude Enterprise organization with the HIPAA configuration applied, which brings local Claude Code and Cowork under Anthropic's Business Associate Agreement (BAA), each is off until an Owner turns it on in Organization settings > Connectors. Turning one on does not bring it under the BAA, so members must keep protected health information (PHI) out of it.